**Passing `unrestricted_paths` in my self-hosted Managed Agents SDK worker code now throws an error. What replaced it?**

The old `unrestricted_paths` option is no longer accepted by the SDK tooling, and passing it raises. Remove it and name the directories you need in `allowed_roots` (also spelled `allowedRoots` or `AllowedRoots`, depending on the SDK).

`AgentToolContext`, the SDK context used with the agent toolset, confines the file tools (`read`, `write`, `edit`, `glob`, `grep`) to the working directory plus whatever `allowed_roots` contains. Each extra directory that those tools must reach needs to be added there. Memory store directories are the exception when you use `EnvironmentWorker`, which adds them for the session itself.